Keeping the prompt cache alive while a Claude API conversation changes course depends on the form the change takes. New instructions that might go into the system prompt can travel as a mid-conversation system message. A different effort level that might be set through top-level `effort` can use per-message effort, a beta feature. Both forms preserve the cache, but only where the model supports them, so confirm support first. For a new tool, the in-message route is the beta feature named add, remove, or turn off tools.